**How to tell the tunnel's token file was saved**

A fresh timestamp and a nonzero size are the two signs to look for. They appear in the output of this listing on the Docker Compose host of a Claude Enterprise MCP tunnel:

```bash
sudo ls -l data/connect-token
```

The file gets there when the connect token is piped into `sudo install -m 0400 -o 65532 -g 65532 /dev/stdin data/connect-token` from the deployment directory. With both signs present, run `docker compose up -d` in that same directory to bring up the tunnel stack.